**Q: We don't have production traces. Am I right that none of our verdicts can be marked `high` confidence in the single-agent-loop-kit inventory?**

Yes, that follows from how Anthropic's single-agent-loop-kit defines the `confidence` column, which rates how well each agent's verdict is supported. A verdict is `high` only when the code and the traces both show it, so without traces that level is out of reach. It is `medium` when only one of the two shows it, or when the traffic figure is inferred. It is `low` when it is a guess that the agent's owner has to confirm. A verdict backed by your code alone would therefore be `medium`.